For US studies, the clinical-trial-protocol skill in Anthropic's anthropics/healthcare repository has participants sign a HIPAA Authorization, described in subsection 10.3, Confidentiality and Privacy. The authorization covers use of Protected Health Information (PHI) for research, disclosure to the sponsor, disclosure to regulatory authorities and disclosure for safety reporting. It specifies the types of PHI to be used, who may use or disclose it, the purpose, the expiration or a statement that there is none, and the right to revoke.